Payloads sent through MCP tunnels on Claude Platform (research preview) never cross Cloudflare's network, the tunnel transport, without encryption. The guarantee comes from the order of setup: a tunnel with no registered certificate authority receives no connection from Anthropic. The step that must come first is registering a CA certificate for the tunnel.